**Self-test for operators: five risk detection scenarios**

Each scenario concerns risk detection in self-hosted Claude Managed Agents, which checks agent sessions and flags risky ones. Predict the outcome, then read the answer.

**1.** The settings file contains the following. What happens at startup?

```yaml
risk_detection:
  serve: true
  retention_age: 240h
```

*Answer:* The server doesn't start. `retention_age`, which sets how long reviews and past checks are kept, is under `672h`, and `serve: true` was set by hand. Without the `serve` line, a server offering risk detection would use `672h` instead and still delete data.

**2.** `inference.provider` is `gateway`. A developer opens the **Risk detection** page and runs a check.

*Answer:* The page appears, yet the check fails immediately, as every check does in this setup. The providers that work are the Claude API, Amazon Bedrock, Claude Models on Google Cloud (Google managed) and Microsoft Foundry.

**3.** An administrator pauses an agent. A developer who can update that agent tries to resume it.

*Answer:* The developer can't. Pauses made by an administrator or by risk detection need an administrator to resume. Other pauses can be lifted by anyone who can update the agent.

**4.** `console.timezone` was never set. When does the daily check run?

*Answer:* At 6:00 AM UTC, because the default is `UTC`. An IANA zone in that key (`CMA_CONSOLE__TIMEZONE`) changes the zone of the check and of times in emails.

**5.** Finance asks someone with the `user` role for a check's cost and the spending ceiling.

*Answer:* Only `admin` sees what a check cost. The spend limit is $2,000 USD a day at list prices.